**Chatting with Claude while Code Mode code keeps running**

*Any way to keep talking to Claude during a 40-minute build in Code Mode?*

Yes, with background code. Code Mode is Claude Code's experimental feature in which Claude makes tool calls from JavaScript that it writes. When that code runs in the background, the conversation stays open to you, and the code gets up to two hours. Code that Claude waits on is stopped after ten minutes, so a 40-minute build needs the background.

To get background code, begin the session in auto or `bypassPermissions` mode. With Code Mode on, this starts a session in auto mode:

```bash
claude --permission-mode auto
```